**Fetching the next page of a role's permissions**

When a role's permissions span more than one response from the Claude API, a client continues by sending back the token found in the earlier response's `next_page` field. Code should handle that value as an opaque string, with no attempt to decode or read meaning from it, since its format may change without notice. On the List Compliance Role Permissions endpoint (`GET /v1/compliance/organizations/{org_uuid}/roles/{role_id}/permissions`), the token belongs in the optional query parameter named `page`.